**Nobody on my team paused this agent, but it's paused, and after our admin brought it back it was paused again. What's going on? Self-hosted Claude Managed Agents, risk detection shown in the console.**

That pattern fits an automatic pause from risk detection. Lifting such a pause doesn't settle the matter, because the next check can pause the agent again.

Only an administrator can lift an automatic pause, so the request has to go through your admin each time, even if someone else created the agent. In the console on your server, the unpause action is labeled **Resume**.